A reorganization plan at an audiobook blurb service lists five Claude workspaces to retire. Before signing off, the platform engineer wants to know whether publishers who pay for their own usage depend on any of them.

The value to check is the OAuth app's default workspace, which the API names `connection_token_workspace_id`. In Claude Platform OAuth, a Beta Service whose behavior can change, the access token of a `billing:attribution` connection (one that bills a customer's Claude organization) authenticates as the app's operator service account in that workspace.

Archiving matters because it is a revocation event. When the workspace that a connection's tokens run in is archived, those tokens are revoked. The current access token goes too, however much of its lifetime of up to 1 hour remains. The engineer should compare the retirement list with `connection_token_workspace_id` and hold back any workspace where publishers' tokens run.